**A conversation between two engineers about a growing tool library**

*Marta maintains an internal assistant on the Claude API, running `claude-sonnet-5-6`. Dev has just joined the project.*

**Dev:** We register about two hundred tools and send them all into context on each request. Is that a problem?

**Marta:** It causes two. The definitions bloat the context, and tool selection gets less accurate. Both worsen as the library grows, which is why Claude Platform has the tool search tool. Claude searches the catalog and loads only what it needs. It works on Claude 4.5 and later models, ours included.

**Dev:** How bad is the bloat in practice?

**Marta:** Take a typical multiserver setup with GitHub, Slack, Sentry, Grafana and Splunk. Its definitions can consume around 55k tokens before Claude has done anything. Tool search typically removes more than 85 percent of that, because a request loads only the 3–5 tools it calls for.

**Dev:** Suppose tokens weren't a concern. Could we carry on as we are?

**Marta:** The accuracy issue would remain. Claude's ability to pick the right tool degrades once more than 30–50 are available, and we're far beyond that range. With tool search, Claude chooses from a focused set loaded on demand, so accuracy stays high even across thousands of tools.

**Dev:** We already have search code of our own. Do we have to use Anthropic's version?

**Marta:** No. The built-in tool runs server-side, but a custom client-side tool search implementation is also an option.